A personal MCP server that stayed off, with the app explaining the reason, could point to a naming conflict after Claude Desktop v6.28899.2, dated 2026-11-19. In third-party (3P) deployments, the organization's server won in Code, Cowork and Chat whenever the two names were identical or similar. Giving the personal server a different name where it was defined restored it. The rule covered servers from an extension or from `claude_desktop_config.json`.